**I reused last time's EFS setup file for a fresh bucket. How do I start over cleanly?**

An earlier setup file leaves roles with fixed names like `anthropic-efs-ingest`. Anthropic doesn't accept a new bucket for Enterprise Frontier Safeguards (EFS, in beta) customer-owned storage with such roles. If the bucket has never passed **Test setup**, changing the roles won't get it through. Do this instead:

1. Delete the storage destination in the Claude Console.
2. Run **Connect storage** again with a new bucket name, using the file or values that the dialog provides. With Terraform, work in a new folder and don't apply in the old one.
3. Remove the earlier roles only if no other bucket relies on them. After that, you can delete the unused bucket.